One merged pull request can change how Claude Tag works in many Slack channels. If a skill for Datadog queries is attached to a scope, all channels under that scope get it, including ones other than the channel that prompted the edit. That reach suits API usage notes, shared runbooks and tool gotchas, and it's why one channel's preferences go in channel memory. This scope-wide reach applies to skills kept in the skills repository.